A genealogy society has scanned nine hundred old parish newsletters and wants Claude to list the family names in each. The volunteer developer wrote a script that sends one file, waits for the reply and moves on. Nobody needs an instant answer, since the index will be published next month.

The Message Batches API suits this job, because it lets an application submit many PDFs in one request. Each newsletter becomes one entry in the batch, with its own label and its own message containing the document and the prompt. In the Python SDK, the whole list goes to `client.messages.batches.create`.

The script's structure changes as a result. Batches process asynchronously, so the submission does not bring back the names. The volunteer splits the work into stages: submit the batch, check its progress, and retrieve Claude's results once processing ends.